A karaoke app's lyric-hint service handles requests around the clock, and its developer has booked a one-hour slot on Friday to move the workspace onto an encryption key that her company controls. Her plan ends with "confirm, or undo."

Both words need revising. The Claude Platform feature is a customer-managed key, also called CMEK: an encryption key in the company's own key management service that encrypts its data. With no such key attached, Anthropic encrypts the data with an Anthropic-managed key.

On a workspace that already serves traffic, like this one, a customer-managed key takes up to a day to take effect, so the confirmation moves to Saturday. There is no undo step, because attaching a key is permanent. It also turns off some features, so she checks what gets turned off before attaching anything.